Mei teaches history and filmed herself pacing at the front of her classroom. She drifts out of frame, the wall behind her is cluttered, and she wants on-screen text so students can follow without sound. According to its Claude marketplace listing, the Cardboard video editor can add word-by-word captions, animated titles, music, sound effects and a voiceover. The listing also says Cardboard can reframe a video to keep the speaker in shot, remove the background, or change the look with a color grade, which is an adjustment of the video's colors. Mei could ask in the chat for captions, a title for each topic, a reframe that follows her and the background removed, then watch the result there.